**Decision guide: cap effort for the organization or for a custom role?**

Claude Enterprise admins can limit the effort level, meaning the amount of computation applied per response, that members may select on each Claude model. Raising effort yields more thorough responses at the cost of more usage. Confirm first that the model has effort settings at all: some models don't support them, and the levels on offer vary from model to model.

**Choose an organization cap when the limit should bind everyone.** It applies to Primary Owners, Owners, Admins, and Users alike. In Organization settings > Models, find the model under Model access, pick the maximum in its effort level dropdown, and click "Save." Expect a side effect: any custom role whose cap for that model sits above the new organization cap is lowered to match it.

**Choose a role cap when only some people need a tighter limit.** Click the role, select its "Models" tab, click the gear icon next to the model, choose a level, and click "Save." The role's cap has to be at or below the organization's cap for that model.

**A role cap will not work for members on standard roles.** Role-level limits affect only members whose role is set to "Custom." Members with the User, Admin, or Owner role can select any level up to the organization's cap, so among these settings only the organization cap restricts them.

**Members who are mid-conversation are affected promptly.** If a cap is lowered while a member has a higher level selected, that member's next message on the model uses the new maximum.